**Q: I'm writing a helper that takes any entry from our tool registry and defines it mid-chat. Which entries will the Claude Messages API accept, and which need special handling?**

Nearly all of them pass through unchanged. Under the `inline-tools-2026-09-15` beta header, the `definition` inside a `tool_definition` has the same form as an entry of the `tools` array. Custom tools, Anthropic-defined client tools and Anthropic-defined server tools all qualify, along with their usual configuration, including `cache_control` and `defer_loading`.

Your helper should branch on two tools. During the beta, computer use and browser use can't be defined in a message, and the request returns a 400 error that says so. Declare those in `tools` at the start, then offer them with a `tool_addition` block that names them by reference. One more check: a deferred definition can't carry `cache_control`.